Sixteen cases were too few to divide, so a beekeeping supplier's developer scored all of them in every round of tuning his Claude-powered hive-care advisor. The score rose, and the owner wants to print it in the catalogue.

The eval hill-climbing workflow (`/claude-api hillclimb`) treats this number cautiously. When an eval is not split, as with a small set or a cross-case metric such as ranking, per-round scores are labelled **directional** in the report. No held-out set exists, so the cases being scored include ones whose failures shaped the changes. The headline is a number to iterate on and is not one to publish. It still carries information: an improvement that holds across reps, the repeated runs of each prompt, is real signal that he can use to steer the next round.